Three modules in a climbing gym's Rust backend talk to Claude: one writes route descriptions, one answers membership emails, and one summarizes feedback. Each was written by a different person, and each sets up its own connection object in its own way.

Anthropic's Rust SDK (in beta) calls that object `Client`, and the recommended pattern is to build one and clone it wherever it's needed. There are two simple constructors. `Client::from_env()?` takes no arguments, and `Client::new(key)` accepts an explicit API key.

```rust
use anthropic::Client;

let client = Client::from_env()?;

let routes_client = client.clone();
let email_client = client.clone();
let feedback_client = client.clone();
```

The gym's team can move construction into startup code and hand a clone to each module. If the program already holds the key as a value, `Client::new(key)` replaces the zero-argument call and the cloning stays the same.